The opening summary of Claude's monthly recap is a short headline and paragraph describing the user's month with Claude. It names the actual work and themes from the user's conversations rather than offering generic praise. Another section, "What you used Claude for," gives a proportional breakdown of the themes and topics brought to Claude over the period, each with a short description and a percentage. Recaps are designed not to lead with sensitive or distress-related topics or to itemize them with counts or percentages. The recap is available on Free, Pro, Max, and Ultra plans with memory on.